**Decision guide: which side of MCP does a project need?**

MCP (Model Context Protocol) involves a server, which offers functionality such as tools, and a client, which lets an application communicate with the server and access that functionality. The questions below help place a project that uses Claude through Amazon Bedrock.

**Does the project need both a client and a server?** Normally it does not. A developer usually implements one or the other. The Python project in the Claude Academy course "Claude with Amazon Bedrock" contains both, but only to demonstrate how the two work together, so its layout should not be read as a requirement.

**When is the client the part to build?** The client is the right piece when application code has to reach an MCP server and make the server's functionality available to Claude or to other parts of the system. It serves as the bridge between the two. In practice, the application turns to the client to obtain the list of tools that it sends to Claude, and again to execute a tool whenever Claude requests one.

**Can the tool list go to Claude on Bedrock as it arrives from the server?** It cannot be assumed to fit. MCP tool definitions do not exactly match what Claude expects, because the tool schema format in the MCP spec differs slightly from what Bedrock requires. An application that combines an MCP client with Bedrock needs a conversion step between listing the tools and sending them to Claude.